Four tools, named `fetch`, `search`, `summary_search` and `todo_search`, become available to Claude through one meeting-focused entry in the Claude marketplace. They belong to the connector for TwinMind, an app described in its listing as an AI meeting memory that automatically captures and transcribes meetings and makes them searchable from Claude.